A message thread lets the Claude Messages API hold on to a conversation, so that each later request needs to send only the new messages. The feature is in beta and changes the stateless default, in which the full history travels with every request. A thread is best-effort and short-lived, which means the application still has to keep the whole conversation on its own side.